A gateway administrator at an engineering consultancy kept a short list of approved feature flags and removed any others from passing requests. Developers who use a claude.ai login now get `401` errors, while their credentials are valid.

The filtered header is `anthropic-beta`, where Claude Code sends comma-separated capability values for each request. When a developer authenticates with a claude.ai login, this header also carries an OAuth capability that the upstream requires. Stripping it fails those requests with `401`, which matches what the developers see.

The fix is to forward `anthropic-beta` verbatim. Adding one more value to the list wouldn't hold for long, because the set of values changes with Claude Code releases. An LLM gateway shouldn't allowlist individual values; the administrator removes the filter and lets the whole header through as Claude Code wrote it.